**Shared memory notes: fine in the first user message as long as updates use tools?**

*Our Claude agent loads a memory store that other people can write to. I seed the conversation with it as user text, then deliver changes as tool results.*

The first version needs the same treatment as the updates. Stored memory, or an instruction file that others can edit such as `AGENTS.md` or `CLAUDE.md`, belongs only in a `tool_result` block when your user would not expect Claude to trust it.

Three places are ruled out: a system message, which Claude follows as your own instruction; the text of a user message; and, in new conversations, the top-level `system` field. For conversations already running, be careful: pulling the text out of the opening message or `system` is an edit that invalidates earlier thinking.